**Q: Claude Opus 5.6 on Amazon Bedrock: zero data retention or 30 days? Who do I ask?**

Plan on 30-day retention until your eligibility is confirmed. Claude Opus 5.6 is a Covered Model, meaning it requires 30-day data retention unless your organization qualifies to use it with zero data retention. When you use Claude through a cloud provider, ask your account team whether you can run the model there with zero data retention. Unless Anthropic has confirmed that you're eligible, use it with 30-day retention. On Amazon Bedrock specifically, AWS can also confirm your eligibility.

One caveat on ordering: if you run a platform that offers Claude to your own customers, the platform rules apply to you first, ahead of the cloud provider rules.